Logging `response.usage` per request, or not logging it, helps decide how precisely a Claude API cost report can state savings. With app-side usage logs, each lever's ceiling (its maximum possible saving) can be quoted as a percentage of the current bill. A pure code read, with no logs, no usage and cost reports and no bill total, supports less: only relative buckets such as "largest / medium / small" or an order-of-magnitude band, without specific figures.